The active workspace line in `ant auth status` is the thing to read when a Claude Platform resource that you created has vanished. `ant` is the Anthropic CLI, and its interactive-login tokens are scoped to at most one workspace. If the workspace shown differs from the one in which the agent, session or file was created, you have found the usual cause, since the Claude API shows only resources of the token's workspace.

```sh
ant auth status
```